**Q: We just connected Claude to Databricks and I was about to type "Analyze customers." A coworker said that's too vague. What should I write instead?**

Your coworker is right. When prompting Claude with the Databricks integration, be specific about the data you are looking for. Replace "Analyze customers" with a request that starts like "Show me our top 20 customers by…" and finish it with the measure you care about, such as revenue. That wording tells Claude which records you want, how many, and how to rank them. You still write in plain English: Claude uses Genie, the Databricks natural language interface, to translate the question into a SQL query that fits your tables and columns.